**What has eSentire's leadership said about benchmarks compared with real security work?**

Dustin Hillard, eSentire's CPTO, drew the contrast in Anthropic's customer case study. "Benchmarks measure whether a model can solve a known problem in a controlled environment," he said. "We needed Claude to solve unknown problems in live customer environments, thousands of times a day, with expert-level depth on every single one. That's a fundamentally different challenge, and Opus 4.6 is meeting it." Opus 4.6 is Claude Opus 4.6, the model behind eSentire's Atlas platform. Hillard also described the earlier tradeoff: "Before agentic investigations, we had to choose between depth and speed."